`POST /v1/sessions/$SESSION_ID` with a `budget` body changes the spend cap of a Claude Managed Agents session that already has one (beta `managed-agents-2026-04-01`). The replacement cap may be higher or lower than the previous value. It must, however, exceed the list cost (spend measured at list prices) that the session has consumed so far. This cURL call sets the cap to $40.00, with the amount in cents:

```bash
curl -X POST https://api.anthropic.com/v1/sessions/$SESSION_ID \
  -H "Content-Type: application/json" \
  -H "x-api-key: $ANTHROPIC_API_KEY" \
  -H "anthropic-version: 2026-10-21" \
  -H "anthropic-beta: managed-agents-2026-04-01" \
  -d '{ "budget": { "type": "limit", "max_list_cost": { "amount": "4000", "currency": "USD" } } }'
```